**Q: A channel's page in Claude Tag admin settings says my settings aren't applied. Did I lose the instructions I wrote?**

Nothing is gone. When a Claude Tag workspace or channel page displays a notice that its settings aren't applied, everything you configured there is kept.

Check the exact wording, because the fix depends on it. If the notice reads "These settings aren't applied while Claude Tag is disabled. They're saved and will take effect once it's enabled.", go to the **Slack** page (**Claude's access > Channels > Slack**) and turn on **Respond in channels**, the Team plan switch at the top of the **General** tab that turns Claude on or off in Slack channels. Your saved settings then take effect.